"Will the pricier storage option make replies start sooner?" asks the developer of a board-game rules helper, which puts a 200-page rulebook in each request to `claude-opus-5-6`. Players ask questions mid-turn and dislike waiting.

In Claude's prompt caching, which reuses an already processed prompt prefix, the 5-minute cache and the 1-hour cache behave the same with respect to latency. With either one, long documents generally see improved time-to-first-token, the delay before the first piece of output arrives. The choice therefore turns on how far apart the questions come. If players ask more often than every 5 minutes, `{"type": "ephemeral"}` as the `cache_control` value on the rulebook block refreshes at no additional charge. If gaps run past 5 minutes but under an hour, `{"type": "ephemeral", "ttl": "1h"}` fits, at additional cost.